Podcast show notes were coming back from Claude in a different shape every week. The developer of the hosting service had written instructions such as "keep it punchy and well organized," yet one episode got a paragraph and the next got a numbered list.

The fix on Claude Platform is a prompting technique called constraining with examples: the prompt includes a sample of the desired output. Anthropic's guidance rates this as more effective than abstract instructions.

```text
Output following this example format:

<notes>
  <title>Episode title</title>
  <summary>A 40-word summary.</summary>
  <topics>- Bullet points</topics>
</notes>
```

The sample gives Claude a concrete shape to copy. If the show notes had to be JSON that follows a schema, structured outputs would be the feature to use instead, unless the task needed more flexibility than a schema allows.